**Q: I'm writing the event-handler class for a Zoom Video SDK bot on Linux and keep finding more callbacks I don't use. What kinds of empty ones am I expected to include?**

A subclass of `IZoomVideoSDKDelegate` must implement them all, with `{}` for unused ones. The stubs listed by the Zoom plugin's video-sdk/linux skill (anthropics/knowledge-work-plugins) include:

- Sharing: `onUserShareStatusChanged`, `onShareContentChanged`, `onFailedToStartShare`, `onShareSettingChanged`
- File transfer: `onSendFileStatus`, `onReceiveFileStatus`
- Network status and annotation callbacks, such as `onUserNetworkStatusChanged` and `onAnnotationHelperCleanUp`
- `onAudioLevelChanged`, `onSpokenLanguageChanged`, `onChatPrivilegeChanged` and `onSpotlightVideoChanged`

```cpp
virtual void onShareSettingChanged(ZoomVideoSDKShareSetting) override {}
virtual void onAudioLevelChanged(unsigned int, bool, IZoomVideoSDKUser*) override {}
```

Many more exist for live stream, subsession and broadcast. Callbacks are added and removed between SDK versions, so take the complete current list from `zoom_video_sdk_delegate_interface.h`.